Ask Claude and Chat with Claude are two features of Claude Academy with different jobs. Ask Claude takes a question about what the user is learning and answers it based on Academy lessons, with links to courses, tutorials, and use cases. Chat with Claude offers suggestions for what to learn next. On Team and Enterprise plans, both require an eligible seat and the Claude in Academy organization setting turned on.